Two requests reach Daniel, the IT administrator at a regional museum, in the same week. The curator wants a better experience chatting with Claude on her laptop and phone while she writes exhibit text. The web developer wants to add a Claude-powered visitor assistant to the museum's site. Daniel must decide what each person should get.

The goal determines the product. The developer is building an application on Claude models, so he should use the Claude Console, Anthropic's developer platform, to get API keys. The curator wants improved chat on the web, desktop, or mobile, so she should have a paid Claude plan, which offers more usage and priority access during high-traffic periods.

These are separate products, and Claude API usage is billed separately from paid plans. Claude Max, Ultra, and Team plans include monthly credits for the Claude API.